**Q: I've never studied the AI Fluency Framework. Can I jump straight into Teaching AI Fluency on Claude Academy and pick up the basics as I go?**

You would get a light version of the basics, because Teaching AI Fluency only lightly covers the foundational AI Fluency concepts. For a deeper understanding, participants should complete the earlier course, AI Fluency: Framework & Foundations, before they begin. Since the framework is new to you, take AI Fluency: Framework & Foundations first. Then move on to Teaching AI Fluency, the educator-focused curriculum that equips faculty and instructional designers to teach and assess AI fluency.